The Unity Lifecycle Workflow is a concept document in the Video SDK skill of the Zoom plugin, a partner-built Claude plugin in the anthropics/knowledge-work-plugins GitHub repository. It describes a Zoom Video SDK Unity integration as eight stages in a fixed order: get a token from the backend, initialize the Unity wrapper, bind SDK events, join the session, map state to the Unity scene/UI, handle media and participant updates, leave the session, and dispose of the wrapper and resources. The document draws these stages as a top-down Mermaid flowchart.